**Getting `resumption_request_changed` from the Claude API, yet I only touched permitted fields. What should I check?**

Check two causes in Resumable Messages (beta, header `resumption-2026-10-08`).

The first is key order. A resuming request must keep the JSON keys in `tools` and `output_config` in their original order. Some JSON libraries and databases reorder keys, and the request can then return this error even though the values match. Compare the serialized bodies, not the parsed objects.

The second is a permitted change with a side effect. Editing a field such as `thinking.block_binding` can change the blocks that Claude sees. When it does, and the resumption token came from a stop at `max_tokens` or the server timeout, the request returns `resumption_request_changed`.